**Do I need my own cleanup job for `/mnt/memory/`, or does the self-hosted worker tidy up after each Claude Managed Agents session?**

Normally the worker handles it. The SDK worker (`EnvironmentWorker` in Python, TypeScript or Go) downloads each attached memory store to `/mnt/memory/<store-name>/` and deletes that local copy at teardown. The gap is a killed worker: the deletion doesn't happen, and the copy remains on your filesystem. Because the working copy sits on your infrastructure, plan for that case if your hosts outlive individual workers, for example by checking `/mnt/memory/` after a worker is killed. These files are the session's working copy; the store itself and its version history stay hosted by Anthropic.